**Our agent pipeline is tuned around Claude Fable 5's limits. If I move to 5.2, do I have to resize my prompts and output caps?**

Those limits carry over unchanged. Claude Fable 5.2, the current Fable model, has the same 1M-token context window and 128K-token max output as Claude Fable 5. Adaptive thinking, in which the model chooses how much to think, stays always on, and the effort parameter still defaults to `high` on the Claude API.

Two numbers move in your favor. Input falls from $10 to $8 per million tokens and output from $50 to $40. The reliable knowledge cutoff advances from January 2026 to June 2026. Anthropic advises Fable 5 users to consider this migration, since Fable 5 is now a legacy model.